A small regional planning agency had exactly one person managing its Claude for Government tenant. She retired last month, and now nobody can add an organization or hand out seats. Her former supervisor, Ed, owns one organization, but that role doesn't open the tenant admin portal.

Ed can't solve this from inside the product. Tenant administrators are a separate list from organization roles, so his ownership gives him no place on it. When the only tenant administrator leaves the agency or loses access to their account, the agency has to contact Anthropic to have a new tenant administrator appointed. After that, the new administrator can add others on the Admins page without further help from Anthropic.